An events agency forms a temporary team in Claude Enterprise for every conference, and old teams pile up. The developer wants a cleanup job that removes a team once its event closes and logs proof of the removal.

The Admin API deletes a group with `DELETE /v1/organizations/rbac_groups/{rbac_group_id}`. The job's Enterprise Admin API key must carry the `write:rbac_groups` scope. Using the Python SDK (beta namespace):

```python
client = anthropic.Anthropic()

deleted_group = client.beta.organization.rbac_groups.delete(
    "rbac_group_01UvWxYzAbCdEfGhIjKlMn"
)
print(deleted_group.id)
```

The response confirms which group was removed:

```json
{
  "id": "rbac_group_01UvWxYzAbCdEfGhIjKlMn",
  "type": "rbac_group_deleted"
}
```

The job can log the `id` along with the `rbac_group_deleted` type. It should skip groups whose `source_type` is `scim`, since the identity provider owns those and deleting one returns 400.